To get a failing build to pass, someone on a solar-monitoring team proposes deleting `RUN test -r /etc/terminfo/d/dumb` from the Debian-based image of their meter-analysis agent. In a sandbox image for self-hosted Claude Managed Agents, that line is meant to stop the build when `d/dumb` is missing. That file is the terminal description that the worker's `bash` reads, and `TERMINFO` must name the directory that holds it.

`/etc/terminfo` is the location on Alpine with `bash` installed. On a base such as Debian or Ubuntu, the file is under `/lib/terminfo` or `/usr/share/terminfo`. The team should find which one has `d/dumb` and write it in both the setting and the check, before any `USER` line. If it is `/usr/share/terminfo`:

```dockerfile
ENV INPUTRC=/etc/inputrc TERMINFO=/usr/share/terminfo HISTFILE=/dev/null
RUN test -r /usr/share/terminfo/d/dumb
```